**A meeting drafted by Claude won't open properly on an Android phone**

Someone asks Claude to schedule a meeting, but the event doesn't open as it should. The troubleshooting steps all point to the calendar app on the device. The phone needs one installed, the app the person wants to use should be the default handler for calendar events, and it should be running its current version. Working through that list is the recommended response when calendar events from Claude for Android misbehave on opening.